**Code exchange and the linking email**

The code exchange is the step in Linked billing (Claude Platform OAuth, beta) where an app's back end exchanges the code after a customer approves the app. It determines whether Anthropic emails the customer about linking. An exchange after approval triggers the email. None is sent if the back end never exchanges the code, or if a customer who is still linked approves again. Messages about linking and unlinking include a link to the customer's Linked platforms page.